Before forming a theory about a CI runner failure, Anthropic's anthropics/oncall-kit says to look up the causes that are already known. The Known causes part of its fictional worked example, `skills/triage/references/runner-infra.md`, directs the reader to search for entries carrying the tag `#runner-infra`. Those entries are kept in `lessons.md`.